# Incident review: a "disabled key" error on a key that was enabled

**Summary.** A Claude Platform workspace protected by a customer-managed encryption key (CMEK) in AWS KMS began returning 400 errors with the code `cmek_key_disabled`. The key had never been disabled.

**What the code means.** A CMEK workspace can return three key errors after setup. `cmek_key_unreachable` is a 503: Anthropic couldn't reach the key, and the request should be retried. `cmek_key_network_blocked` is a 400 caused by network access controls. `cmek_key_disabled` is also a 400, and it means the key management service refused Anthropic's call. Both 400 errors call for a fix to the cause, so the team stopped retrying and investigated.

**Investigation.** The engineer took the four possible causes in the recommended order:

1. Is the key disabled? It was enabled.
2. Was Anthropic's access removed? The access shown on the provider's setup page was still granted.
3. On AWS KMS, does the policy list workspaces but omit this one? The workspace was listed.
4. On AWS KMS, does an IP condition block Anthropic's outbound IP addresses? It did.

To read the policy, the engineer printed it with the AWS CLI:

```bash
aws kms get-key-policy \
  --region <REGION> \
  --key-id <KEY_ARN> \
  --policy-name default
```

The output showed an IP condition, added during a policy cleanup, that shut out Anthropic's outbound addresses.

**Resolution.** The team corrected the condition so that it no longer blocked those addresses. Because two limits apply when access to a CMEK key returns, the engineer reviewed them in Anthropic's CMEK documentation before closing the incident.